Past-month totals from the Usage and Cost Analytics API have no fixed date that marks them as final when they're grouped by project or project tag (beta, Claude Enterprise). The total for a claude.ai project or for a tag value can change after the month ends, even if the report's rows add up. Save each month's report, then request the same month again later and see whether its rows changed.